Drone-photography clients upload shot lists, and an agent on Claude Managed Agents turns them into flight plans. The studio's backend keeps asking whether each run has changed state, and the developer would rather be told.

Webhooks fit. Anthropic sends a POST to the studio's HTTPS endpoint when a session goes through a state transition. Three properties shape the handler:

- The endpoint must use HTTPS and is registered in the Console.
- Every delivery is HMAC-signed.
- The payload is thin and contains only IDs.

Because of the last point, the flight plan itself does not arrive in the webhook body. To see what the agent did, the backend reads the session's events separately, through `GET /v1/sessions/{id}/events` or the SDK's `client.beta.sessions.events.list()`. Webhooks report state transitions; a real-time feed of events comes from the stream at `GET /v1/sessions/{id}/events/stream`.